**The word-limit prompt for Claude Opus 5.6**

The word-limit prompt is system prompt text for Claude API applications with a strict maximum length, which Claude Opus 5.6 can otherwise exceed slightly. Its first two sentences set the target:

```text
When you're given a maximum word or character count, by the user or in these instructions, aim for about 70% of it, because your replies come out longer than you estimate. When you edit the user's own text or write a piece for a form or application, stay just under the limit instead.
```

Add it only if the limit is strict. In Anthropic's testing, the full prompt kept nearly all replies within the limit, most of them about 20 percent under.